**The "last run was blocked" warning**

"The last run was blocked because it couldn't access something it needs, or your organization's policy doesn't allow it." is a warning shown under **History** for a Claude Code cloud scheduled task, a feature in research preview. Start by checking that your GitHub access covers the repositories in the task. If the access is complete, the next step is to ask an Owner of your Claude organization whether a policy is blocking the task.